Raw prompt text never goes into the record that the Claude API keeps when it compares consecutive requests for a prompt cache miss. What gets stored is a set of cryptographic hashes plus estimates of token counts, scoped to your organization and workspace. It stays for a limited period so the next request can be checked against it, and it is put to no other use. In cache diagnostics, this record is called a fingerprint.